**I'm scripting our tag setup with the Claude API's beta organization endpoints, and the script may run more than once. My understanding is that adding a value a project tag key already has just hands me back the existing one without altering it. Is that right?**

Yes, that's correct. The call you want is Add Project Tag Value, a POST request that adds a value to a project tag key's list:

```
POST /v1/organizations/apps/project_tag_keys/{project_tag_key_id}/values
```

If the value is already on that key's list, the endpoint returns it unchanged, so a second run of your script leaves existing values as they were. Returning a value unchanged also applies to its archived state: an archived value stays archived, so look at `archived_at` in the response.